Whether a trace continues from an Anthropic SDK tool span into an MCP server depends on both ends of the connection. The SDK makes its tool span current while it calls the MCP tool. The MCP client library must then pass the trace context along, and the server must read it before it can add spans under the tool span. The Ruby, PHP, Java, Go, and TypeScript MCP SDKs don't pass it by themselves. C#'s `ModelContextProtocol` package does, as does Python's `mcp` package from version 2.0, and the context travels in `_meta`.